An IT integrator at a small plant needs to bring data from an in-house system into the same workbook as the ERP and quality records. The system has its own IDs and a few fields that nothing else tracks.

In the claude-for-manufacturing plugin (anthropics/claude-plugins-official), the `custom-connector` skill maps new systems onto the consolidated dataset schema, and the contract sets three requirements.

First, every mapped row carries the columns common to all rows, including `source_system` and `source_ref` (file and row, or connector record ID).

Second, keys map to the pair, not the single column. The new system's own identifier goes in the verbatim column, such as `part_number_verbatim`, and the normalized form, such as `part_number`, comes from the ladder, the documented key-normalization steps.

Third, a field with no home in the schema does not go in. Either the schema gains it with a version bump or the field stays out.